**Q: Hi! First protocol here. How does the sample wording in the anthropics/healthcare clinical-trial-protocol skill's NIH/FDA template describe what happens before someone signs up?**

The example text in Section 10.1.1.2, offered as a guide to customize, treats informed consent as a process that starts before the individual agrees to participate and continues throughout participation. The participant is asked to read a consent form approved by the Institutional Review Board (IRB). The investigator explains the study's purposes, procedures and potential risks, along with participants' rights, in terms suited to the participant's comprehension. Participants can review the form carefully and ask questions before signing, and they should have the chance to discuss the study with family or surrogates or to think it over.